An event planner has to open sign-ups for a conference and wonders how much detail a request to Claude should contain. Claude Academy's sample prompt for an interactive PDF registration form is a good pattern to copy.

That prompt goes section by section: Attendee Information, Registration Details, Session Interests and Communication Preferences. It marks full name and email as required, and company/organization and job title as optional. For choices it names the input type: a dropdown of ticket types with prices (Full Conference Pass $899, Single Day Pass $349, Virtual Access $199, Student Pass $99) and checkboxes for dietary preferences (Vegetarian, Vegan, Gluten-Free, Other). It closes by requesting a professional color scheme, a branded header with the event's name, venue and dates, and contact info. The planner can swap in her own sections, prices and venue.